`SSL certificate verification failed` in a Claude Code error means that Claude Code received a TLS certificate it couldn't verify. The message begins like `Unable to connect to API: SSL certificate verification failed (UNABLE_TO_GET_ISSUER_CERT_LOCALLY)` or the same text with `(SELF_SIGNED_CERT_IN_CHAIN)`, and it goes on to say what to fix. The wording changes during `/login` and the startup connectivity check, where the same failure reads `SSL certificate error (UNABLE_TO_GET_ISSUER_CERT_LOCALLY). The certificate isn't trusted.`